To stop early payouts, the developer of a pet insurance claims agent added a system prompt line: "Never pay a claim until the adjuster's review comes back." The review is a slow tool call that runs in the background on the Claude API, and the developer asks whether that line is enough.

It isn't the right safeguard. With async tools, Claude keeps working while a call runs, so it can call the payment tool before the approval or check has passed. The application's own code is the main safeguard for risky steps such as a deploy, refund or payment. The developer should enforce the adjuster's approval inside the function behind the payment tool, refusing the call until the company's records show that the review passed. Claude's reading of a tool result shouldn't be what holds the step back.